The marketing lead at a small bakery chain has an idea for a playful Snapchat effect for a seasonal launch. She can describe it in a paragraph but doesn't want to click through panels to arrange every piece of the scene.

The Lens Studio AI extension, listed in the Claude marketplace, is aimed at this gap. According to its listing, it can build complete Lenses, the AR effects for Snapchat and Spectacles, from text descriptions. The listing also says it can manipulate scene objects, components, and assets conversationally. In practice she would write out the effect she has in mind, then keep adjusting the scene by asking for changes in plain language. Before installing, she needs Lens Studio 5.15 or later running, because the extension requires an active Lens Studio session to connect.